**Four misconceptions about the session tool runner in Claude Managed Agents**

Custom tools in Claude Managed Agents are executed by your application. The Python, TypeScript and Go SDKs include a session tool runner that makes those calls for you, skipping denied and closed calls and reconnecting when needed. These beliefs about it are wrong.

**"The runner handles approvals."** A call whose `evaluated_permission` is `ask` waits for a `user.tool_confirmation`, and your own event loop has to decide whether that confirmation allows or denies. Choosing the `auto` permission policy does not remove the job, since `auto` can return `ask` as well as `always_ask` does.

**"Only my code can approve a call."** The first confirmation for a call is the one the runner acts on, and the sender makes no difference. An agent able to reach your API credentials could therefore confirm its own call. Store those credentials where the agent cannot get to them.

**"It's harmless to hand the runner every tool."** Half of this is right: the runner should receive each custom tool that this client answers. The agent toolset (`agent_toolset_20260401`, with `bash`, `write`, `edit` and the rest) is the exception on a cloud environment. Anthropic runs those tools on the session's container, and a runner that holds them would execute the sandbox's commands on your machine too.

**"Each call runs exactly once, for as long as it takes."** A call has 325 seconds, a limit that `ToolTimeout` changes in Go. A tool that was mid-run when the process died is executed again. A tool that sends an invoice or adds a database row has to tolerate a second run with the same input.